A freelance web developer, Tomás, keeps five terminal tabs open for five clients and can't tell which Claude Code conversation is which. His workaround is a sticky note listing session IDs.

Claude Code lets him label a session when he starts it. The `--name` flag, short form `-n`, sets a display name that appears in the terminal title and in `/resume`:

```bash
claude -n "my-feature-work"
```

The label also replaces the ID when he returns to the work. Running `claude --resume <name>` reopens a named session:

```bash
claude --resume my-feature-work
```

If a conversation drifts to another job halfway through, Tomás doesn't need to restart. The `/rename` command, typed inside the session, changes the name mid-session and also shows it on the prompt bar.